**Choosing which sites a Managed Agents web tool reaches**

An agent in Claude Managed Agents (beta header `managed-agents-2026-04-01`) can have its web access limited in two ways. To confine a tool to a fixed set of hosts, list them in `allowed_domains` (`allowedDomains` in Java and PHP, `AllowedDomains` in C# and Go). To shut out particular hosts, list them in `blocked_domains` (`blockedDomains` in Java and PHP, `BlockedDomains` in C# and Go). Either field goes on the `web_search` or `web_fetch` entry of the agent toolset's `configs`, the same entries that take `enabled` and `permission_policy`. This Python entry keeps search on one site:

```python
{"name": "web_search", "allowed_domains": ["arxiv.org"]}
```